**Running one async Claude stream on your own thread pool in Java**

Sometimes a single stream's chunk callback should run on threads that your application chooses, while the rest of the client keeps its configured executor. The Anthropic Java SDK for the Claude API allows this per call. Create an `Executor`, start the async stream with `createStreaming` and your `MessageCreateParams` (`params`), and supply the executor after the lambda, as the second argument to `subscribe()`.

```java
AnthropicClient client = AnthropicOkHttpClient.fromEnv();
Executor executor = Executors.newFixedThreadPool(4);

client.async().messages().createStreaming(params).subscribe(chunk -> System.out.println(chunk), executor);
```